For members of a Team or Enterprise organization to use Projects, the public beta where Claude coordinates tasks as parallel threads, an Owner has to enable it. First confirm the organization and seat requirements, because some organizations can't use the feature. Then work through three pages of **Organization settings** in sequence: on **Claude Code**, turn on **Cloud sessions**; on **Capabilities**, turn on **Chat and Cowork unified**; and last, on **Projects**, turn on **Project coordinator**.